**We have a plugin that's enabled but never loaded because of a bad display field in its `plugin.json`. I assume it stays dormant after we upgrade Claude Code?**

No, that assumption fails at version 2.1.326. Before that release, an enabled plugin could be refused for having a malformed display field in `plugin.json`. Claude Code 2.1.326 changed this, and such plugins now load, bringing their hooks and MCP servers with them. A plugin that was enabled but inactive for this reason can therefore start running after the upgrade. The changelog carries a specific warning on this point: "administrators should check the plugins they deploy".